**`cost_type` vs `token_type`: aren't those two names for the same breakdown?**

They cut different things. Both are grouping dimensions on the cost endpoint of Claude's beta Usage and Cost Analytics API, `GET /v1/organizations/analytics/cost`.

`group_by[]=cost_type` splits every row by the kind of charge, giving one row each for `tokens`, `web_search`, `code_execution`, and `session_usage`. `group_by[]=token_type` touches only the token cost, dividing it into a row for every token type, such as `cache_read_input_tokens`.

Choose `cost_type` to learn how much went to web search compared with tokens, and `token_type` to learn how token spend is distributed. You can send both in one request. With either one present, `requests` is `null` on every row.